**"Possible 400 error" models**

"Possible 400 error" describes how Claude Fable 5.1, Claude Opus 5.5, Claude Sonnet 5.5, and Claude Haiku 5.5 treat a failed prefix check when `prefix_mismatch_behavior` is unset. The prefix check tests whether the content before a resent thinking block has changed. One outcome is that the API rejects the request with a 400 error. The other is no error: the failing blocks reach the model as ordinary input, they are billed, and Claude works from reasoning about content that has since changed.